# Decision guide: which Compliance API endpoint for a file, artifact or project document

The Compliance API gives Claude Enterprise organizations access to claude.ai files and artifacts by ID. These objects have no list endpoint of their own, with one exception: List code artifacts enumerates the artifacts it covers, such as Claude Docs documents. Every other ID comes from the `files`, `generated_files` or `artifacts` array on a message returned by Get chat messages, or, for project-level uploads, from the project attachments endpoint.

Ask first where the ID came from, then whether you need content or only metadata.

| Origin of the ID | Content | Metadata only |
| --- | --- | --- |
| `files` array, or a `project_file` attachment | Download file content | Get file metadata |
| `generated_files` array | Download a Claude-generated file | Get generated-file metadata |
| `version_id` in the `artifacts` array | Download artifact content | Get artifact metadata |
| `project_doc` attachment | Get project document content | Get project document metadata |

Three details affect the choice:

- The ID's prefix is no guide. A `generated_files` array can hold both `claude_gen_file_...` and `claude_file_...` IDs, and the two generated-file endpoints accept every ID in that array.
- The two project attachment types part ways. A `project_file` uses the same endpoints as chat uploads, while a `project_doc` has its own pair and its content is plain text.
- An artifact is a versioned document, and Download artifact content returns the text of one version.

To find Claude Docs documents, call List code artifacts and pick the entries whose `artifact_type` is `claude_docs`. Those entries have an empty `versions` list and a `published_version_id` of `null`.